**Worked example: two header errors while embedding a dashboard in an MCP App**

A developer has an MCP App in Claude that shows her product's dashboard in an `<iframe>` inside the app's view, which is one rendered instance of the app's UI. The view opens with no dashboard in it. Her first step is to open the browser's developer console on the Claude page and compare the message with the known causes. Had she been testing in a Claude app, she would have opened the console from the developer tools.

The console error names `X-Frame-Options`. That message has a specific meaning: the site sends `DENY` or `SAMEORIGIN` in that header and has no `frame-ancestors` directive. Her server's response confirms it:

```
X-Frame-Options: SAMEORIGIN
```

The fix is for the site to send a `frame-ancestors` directive, which restricts the pages that can frame it, listing two entries: the sandbox host and `https://claude.ai`. The sandbox host is the host under `claudemcpcontent.com` from which the connector's views load. The directive takes effect despite the older header, because a browser that receives both obeys `frame-ancestors`.

On her first attempt she lists only `https://claude.ai`. The console now shows a different message, a Content Security Policy error naming `frame-ancestors`. This error has two possible causes. Either the site's header leaves out the sandbox host or `https://claude.ai`, or the view has no fixed sandbox host. Her header lacks the sandbox host, so she adds it.

She also checks the second cause. Without `ui.domain` set, each conversation has a different sandbox host. With `ui.domain` set, conversations can share one host, although an app shouldn't depend on that in every conversation.